**If a member deletes a chat that ran on Auto, is the router's classification of it gone too?**

Not entirely. Auto is the model router in the unified Claude experience, in beta for Enterprise plan organizations, and it classifies a chat when picking among Haiku 5.5, Sonnet 5.5, and Opus 5.5. That router classification is stored in two places: with the chat itself and in Anthropic's usage records.

Deleting the chat doesn't clear the second one. The classification remains in Anthropic's usage records after the chat has been deleted.